# Two Free Savings on Claude Platform: Batching and Prompt Audits

Some cost levers on Claude Platform exchange quality for money, and others cut spend while leaving quality alone. Batching and prompt auditing belong to the second group.

**Batching.** The Batch API processes requests asynchronously. In return for accepting results at any point within 24 hours, you pay half price for every token in the request, and that 50% reduction applies to cached tokens as well. The routing rule follows from the delay: a request that nobody is waiting on goes to the Batch API, and everything else stays on the interactive path. For unattended agent work, only prompt caching is a larger free lever.

**Prompt auditing.** A prompt is usually written against one model and then carried forward through several upgrades. Each Claude model generation responds to prompts differently, so over time the prompt collects text aimed at a model you have stopped using. Checking prompts against the model you run today, and repeating the check at each model change, is a free win.

**What comes after the free wins.** The remaining single-model levers are tradeoffs that position the model between cost and intelligence. There are five of them:

- model choice
- effort
- re-running failures at a higher setting
- budgets and caps
- an elapsed-time clock

Among these, the order of attack depends on your model. When a newer version exists, test that upgrade first. When it does not, begin with an effort sweep, which means trying different effort levels on the model you already use.